# The capacity-plan Skill in Anthropic's Operations Plugin

Anthropic's knowledge-work-plugins repository on GitHub includes an Operations plugin, and one of its skills is capacity-plan. The skill plans resource capacity by analyzing workload and forecasting utilization, meaning the share of a person's working hours that is committed. A user calls it with a slash command followed by a team or project scope:

```
/capacity-plan $ARGUMENTS
```

The skill's description names four situations it is meant for: heading into quarterly planning, a team that feels overallocated when someone needs the numbers, a choice between hiring and deprioritizing, and a stress test of whether upcoming projects fit the people on hand.

Planning runs along three dimensions. **People** covers available headcount and skills, current allocation and utilization, planned hires with their timeline, and the capacity of contractors and vendors. **Budget** looks at the operating budget by category, budgets tied to specific projects, variance tracking, and forecast vs. actual. **Time** takes in project timelines and dependencies, critical path analysis, buffer and contingency planning, and deadline management.

The result follows a fixed markdown template. Its header records the team or project, the period and the team size. Six sections come beneath it, in this order: Current Utilization, Capacity Summary, Upcoming Demand, Bottlenecks, Recommendations and Scenarios. The order moves from where people's hours go today, through the work that is coming, to the actions and alternatives a team can weigh.